**Just checking my understanding: in quote-build, hours from a draft geometry estimate stay out of the quote unless I approve using them in that run?**

That's right. The quote-build skill in Claude for Manufacturing reads the per-line geometry estimate's `approval.status`. `confirmed` means the estimator passed Gate 3, the sign-off on that model, tolerance reading and operation list. `draft` is unconfirmed, so no hours derived from it reach a quote unless the estimator says so in the run. If they do, the internal sheet records who said so and that the model was unconfirmed. There is also a revision check: a `drawing_revision_priced_to` that differs from the intake line's `revision` blocks, since that estimate describes another part.